**Q: I'm seeing `linked_organization_spend_limit_reached` on Claude API calls, but the customer says they're nowhere near the cap they set for my app. How?**

The cap is only one of three triggers. In Linked billing (beta), where requests are charged to a customer's linked Claude organization, this refusal occurs in any of these cases:

- The customer's spend through your app has reached their cap.
- Their organization has hit its own monthly spend limit.
- No credit on their account is able to pay.

If the cap has room, ask the customer to look at the organization's monthly limit and its credit. The refused requests aren't charged to you instead, and on `/v1/messages` the code is reported in `error.details.error_code`.